**Q: My MCP server declares the skills extension and already has `skills/list`. Is that enough, or do I need a way to fetch one skill too?**

Listing alone is not enough. SEP-2640, the MCP Skills Extension (created 2026-04-23, status Final), requires every server that declares `io.modelcontextprotocol/skills` to implement `skills/get` as well. That method returns the entry for a single skill, named by its URI. A skill here is an Agent Skill: a directory of files, minimally a `SKILL.md`, that gives an agent workflow instructions.

The request's `params.uri` MUST be the URI of the skill's `SKILL.md`, so the caller passes `skill://pdf-processing/SKILL.md` rather than the skill's directory:

```json
{
  "jsonrpc": "2.0",
  "id": 5,
  "method": "skills/get",
  "params": {
    "uri": "skill://pdf-processing/SKILL.md"
  }
}
```